`vscode://anthropic.claude-code/open` is a URI handler for Claude Code in VS Code. It opens a new Claude Code tab programmatically and accepts two optional query parameters, `prompt` and `session`. The handler was added in Claude Code 2.1.72, released March 10, 2026.

```
vscode://anthropic.claude-code/open
```